**Q: Admin here. Where does the object that tells Claude Code where to get a marketplace come from? Do I always write it by hand?**

That object is called a marketplace source, and it says where Claude Code fetches a marketplace's `marketplace.json` file. It comes about in one of two ways. You can write it yourself in settings, where its `source` values are used in `extraKnownMarketplaces`, `strictKnownMarketplaces`, and `blockedMarketplaces`. Alternatively, Claude Code builds the object for you when you run `claude plugin marketplace add`, so hand-writing isn't required in that case. Keep it distinct from a plugin source, which is part of a plugin entry inside `marketplace.json` and says where an individual plugin is fetched from.